The Agent SDK monthly credit, offered to eligible Claude Pro, Max, Team, and Enterprise users starting June 15, 2026, has a defined set of exclusions. It does not apply to interactive Claude Code in the terminal or IDE, to Claude conversations on the web, desktop, or mobile apps, to Claude Cowork, or to other features that draw from usage credits. Interactive Claude Code and Claude chat keep using the plan's subscription usage limits as they did before.